An application moving from the Claude API to Amazon Bedrock has to revisit the beta header behind its `tool_addition` and `tool_removal` blocks, which change Claude's available tools mid-conversation. The preferred header on the Claude API, Claude Platform on AWS, Microsoft Foundry and Claude Models on Google Cloud (Anthropic managed) is `inline-tools-2026-09-15`, although those platforms take either one. Amazon Bedrock supports a single option, as does Claude Models on Google Cloud (Google managed), and that option is `mid-conversation-tool-changes-2026-07-01`.